Noor manages developer tooling. She wants plugins from her team's own marketplace to stay current without effort, while a community marketplace should change only when she decides. Separately, her status line script, which prints information about the Claude Code session, shows only a rough guess at how full the conversation is.

Claude Code 2.0.70, released December 15, 2025, added a feature for each need. An auto-update toggle for plugin marketplaces gave per-marketplace control over automatic updates, so Noor turns it on for the team marketplace and off for the community one. The release also added a `current_usage` field to the status line input, enabling accurate context window percentage calculations. The context window is the space a conversation occupies, and her script can read `current_usage` in place of guessing.